Mechanics at a repair chain use an agent that looks up service bulletins on a manufacturer's site. Its developer had heard that page fetching does not happen inside the container, so she expected the container's closed network to be irrelevant to lookups. The lookups still came back as errors.

In Claude Managed Agents, `web_search` and `web_fetch` do run on Anthropic's servers. Even so, when the environment (the reusable container template) uses `limited` networking, its `allowed_hosts` list applies to both tools. The manufacturer's host has to be listed:

```json
{
  "networking": {
    "type": "limited",
    "allowed_hosts": ["service.example.com"]
  }
}
```

The entry has a second effect. A host added to `allowed_hosts` for the web tools is also open to the sandbox, so code that the agent runs in its container can reach `service.example.com` too. `unrestricted` networking and self-hosted environments do not limit these tools.